Nineteen tool names starting with `get_` and one starting with `show_` add up to the 20 tools on the Claude marketplace listing for the Xero plugin. The odd one out is `show_invoices_summary`, which appears directly after `get_invoices` in the list. Examples of the majority pattern include `get_bills`, `get_profit_and_loss` and `get_chart_of_accounts`.